**Sweep mode and direct query mode compared**

The policy-monitor skill, part of the `privacy-legal` plugin in Anthropic's claude-for-legal repository, keeps a privacy policy aligned with real practice through two modes. One looks at work already saved: privacy impact assessments (PIAs), data processing agreement (DPA) reviews and triage results. The other looks at a practice that has only been proposed.

| | Sweep mode | Direct query mode |
|---|---|---|
| Subject | Files in the outputs folder dated since the last sweep | One proposed new practice |
| Read from the config | Outputs folder path, policy document, last sweep date | Current policy commitments and the actual policy document |
| Comparison | Approved practices extracted from each output, against current commitments | Data categories, purposes, third parties, retention, user rights, disclosure |
| Labels | REQUIRED or ADVISABLE | Covered, missing or conflicting |
| For each gap | Current policy quoted, gap described, language drafted | Suggested language |
| Final step | Last policy sweep date updated | Timing recommendation |

Both modes begin with the same file, `~/.claude/plugins/config/claude-for-legal/privacy-legal/CLAUDE.md`.

The sweep's two labels separate a false statement from an absent one. REQUIRED means that the policy misrepresents what the company currently does, and ADVISABLE means that the policy says nothing about it.

The skill's description lists requests that should bring it into play: "does our policy cover this", "we want to start doing X — does the policy need updating", "run the policy monitor" and "policy sweep". It also applies whenever a user wants to find where the privacy policy has stopped matching what the team does. Whichever mode runs, the skill describes its output in the same terms: "here's the gap, here's the suggested language."